A Claude Cowork skill built by one Anthropic sales rep auto-updates Salesforce opportunities after calls. Claude takes the call context, fills in every required field, and writes the description, use cases, notes and next steps. The rep began with a validation step on every update and removed it only after enough manual checks confirmed that Claude was getting it right. Anthropic's guide, which describes five adoption levels, calls this progression of running a skill supervised and then scheduled the Level 2 to Level 3 move, and says it saves hours per week.